**Are strict tools and JSON responses related under the hood?**

*I've always treated Claude's schema-following JSON responses and strict tools as two unrelated systems. A reviewer said they share machinery. True?*

Your reviewer is right. On Claude Platform, structured outputs make Claude's response follow a JSON schema sent with the request, and strict tool use is turned on by setting `strict: true` on a tool. Both run on the same grammar pipeline.

One practical consequence is that a single set of zero data retention (ZDR) terms covers both. Eligibility is qualified: prompts and Claude's outputs are not stored, only the JSON schema is cached, for up to 24 hours since last use, and restrictions apply to Covered Models.